`next_page` decides whether an empty page from `GET /v1/organizations/plugins/{plugin_id}/shares` is final. In the Claude Enterprise Plugins API, an empty page represents the whole list only when `next_page` is `null`. A member-owned plugin that its owner has shared with nobody yields an empty list. An organization-owned plugin yields no list at all: the endpoint returns `404`, since shares exist only on member-owned plugins.